**`OpenTelemetry::SDK::Trace::Export`: two classes for console tracing**

`OpenTelemetry::SDK::Trace::Export` is the namespace that supplies both classes in a console-printing setup for the Anthropic Ruby SDK. `ConsoleSpanExporter.new` creates the exporter, and that object becomes the argument of `SimpleSpanProcessor.new`. The resulting processor goes to `config.add_span_processor` in the `OpenTelemetry::SDK.configure` block. Run the block before the first call that should be traced.

```ruby
OpenTelemetry::SDK.configure do |config|
  config.add_span_processor(
    OpenTelemetry::SDK::Trace::Export::SimpleSpanProcessor.new(
      OpenTelemetry::SDK::Trace::Export::ConsoleSpanExporter.new
    )
  )
end
```